**What does Claude for Government provisioning do when the seat tier someone should get is already full?**

That depends on whether the person is new. If a new person's mapped tier, or the tier marked for them, has no free seats, provisioning doesn't add them yet. If an existing member's mapped tier is full, they keep their current tier or remain **Unassigned**. Neither is forgotten. Claude for Government tries them again at every full reconciliation, the pass that re-evaluates your users, which starts when you change seat allocations or group mappings. They're also retried when your directory updates their entry.